A cold lead can rise to first place on a call list when its engagement score is built on email opens that happened long ago. In one example, 20 opens, all 11 months old, earn 25/25 on engagement, and the person called does not remember the brand. The cause is that the `hs_email_open` field is cumulative, a hazard flagged in the gotchas for the lead-triage skill in Anthropic's Small Business plugin.